`server/discover`, the method that returns a server's protocol versions, capabilities and identity in Model Context Protocol (MCP) specification version 2026-07-28, supports caching. The specification's example response includes two fields at the top level of `result`, next to `supportedVersions`, `capabilities` and `instructions`: `ttlMs` with the value `3600000` and `cacheScope` with the value `"public"`. This excerpt shows them, and both values come from that example:

```json
{
  "ttlMs": 3600000,
  "cacheScope": "public"
}
```